A cache write, meaning tokens written to the prompt cache, is billed above the base input rate on Claude Opus 4.8. Base input costs $5 per million tokens (MTok). The 5-minute cache write costs $6.25 / MTok, and the 1-hour cache write costs $10 / MTok. The longer duration is the more expensive option, at twice the base input price.